**MethodSeal: questions and answers**

*What does MethodSeal do?*
It is a Claude marketplace plugin for pre-registering a methodology, that is, committing to it in advance, and hash-sealing it. The listing's own summary reads: "Pre-register your methodology, hash-seal it, and a pre-tool-use hook blocks any edit to the frozen files unless the change is logged in the open first."

*Are sealed files impossible to change?*
No. The block has a condition. An edit is stopped unless it was logged openly beforehand, so the order is log first, edit second.

*Is it limited to one model or one area of research?*
According to the listing it is not. The wording there is "Any model, any field."

*What is it built with, and does it go online?*
The listing says "Pure Python standard library, no network." By that account MethodSeal relies on Python's standard library alone and does not use the network.

*Which requests are supposed to bring up its workflow?*
The plugin's workflow framework is named "experiment". Its description says to auto-invoke it when the operator makes certain requests, including these:

- "start an experiment"
- "pre-register"
- "design an experiment"
- "seal the pre-reg"
- "run the eval/ablation"

These five are not the complete set; the description covers other requests as well. They range from beginning and designing an experiment, through pre-registering and sealing it, to running the evaluation or ablation.